**So I asked Claude to search the web for coffee shops near me without naming my town, which got me wondering: does web search look at where I am?**

It can. Web search is one of the Claude features that benefit from location data. On a consumer plan such as Free, Pro or Max, asking Claude to find local results through web search may lead it to use your IP address to determine your location at the city/region level. That is a coarse-grained estimate. If you'd rather web search not use location this way, disable it in your privacy dashboard, since this use is optional.